Ravi's startup ships its own chat application, which already connects to Model Context Protocol (MCP) servers. Customers have started asking why the interactive forms and dashboards from their servers show up in other clients but not in his. He needs to decide how to add that.

Those interfaces are MCP Apps, an extension to the core MCP specification, so each client has to support them. A developer building an MCP client has two options:

1. Use a framework. The `@mcp-ui/client` package provides React components for rendering and interacting with MCP Apps views in the host application.
2. Build on App Bridge, a module in the MCP Apps SDK that handles sandboxed iframe rendering, message passing, tool call proxying and security policy enforcement.

Ravi's front end is written in React, so the `@mcp-ui/client` components match his stack. The MCP-UI documentation at mcpui.dev covers usage details.